**Wrong stage, wrong input, disabled feature: Zoom Video SDK web errors**

A call made at the wrong lifecycle stage, while not in a meeting, maps to the error type `IMPROPER_MEETING_STATE` in the Zoom plugin's Video SDK web error reference. Passing something like a bad user ID counts as wrong parameters, which the reference files under `INVALID_PARAMETERS`. Trying to use a feature that has been disabled runs into a locked property, and the error type for that case is `OPERATION_LOCKED`.